**Design note: applying for EFS from AWS or Google Cloud**

A company that runs Claude on AWS or Google Cloud needs to identify its exact offering before planning for Enterprise Frontier Safeguards (EFS), Anthropic's approval-only program that is in beta. Each cloud has two offerings with different access routes.

**AWS.** Amazon Bedrock access to EFS is obtained through AWS. Claude Platform on AWS uses the Verification Portal, Anthropic's site for applying to programs. The applicant there needs the Admin role in the Claude Console, which is selected when signing in from the AWS Console.

**Google Cloud.** For Claude Models on Google Cloud (Google managed), the Anthropic account team arranges access, and the Anthropic sales team is the contact for a company that lacks an account team. Claude Models on Google Cloud (Anthropic managed) uses the Verification Portal. Its applicant needs `roles/claude.admin` on the Google Cloud project whose Claude organization is applying, and that role allows opening the Console from Google Cloud.

**Linked organizations.** On both portal-based offerings, the applicant must also be an Organization Admin in each Claude organization that the company has already linked in the portal.

**Which organization applies.** The company files a single application, from the organization where it plans to use EFS, and does not repeat an earlier one. Government agencies each apply on their own. If the company serves customers from a separate organization on Claude Platform on AWS or Claude Models on Google Cloud (Anthropic managed), that organization is the applicant. To get EFS into the internal organization, the company contacts its account team and does not open the portal from there.